A developer shipping a customer-support plugin wrapped each upload in a resend-on-failure loop and added an `Idempotency-Key` header to guard against duplicates. The version list now holds identical copies, and she wants to remove one.

Neither half of that plan works with the Plugins API on Claude Platform. No endpoint accepts an `Idempotency-Key`, so repeating Create a plugin or Create a version can store the same files twice. A single version cannot be deleted afterward.

The safe approach is to work out whether a failed upload was stored before sending it again. The response often settles it, and ambiguous cases call for checks such as listing the plugin's versions. Those checks are reads, so the API key that the uploader uses needs a read scope in addition to `write:plugins`.